# Annotated listing: one successful Linked billing token refresh

With Linked billing, each linked customer gets an OAuth access token that can bill only that customer, and a refresh token renews it. Claude Platform OAuth is in beta, so endpoints and parameters can change. These excerpts from Anthropic's Python refresh sample cover the path where nothing fails.

```python
TOKEN_URL = "https://auth.claude.com/v1/oauth/token"
JWT_BEARER = "urn:ietf:params:oauth:client-assertion-type:jwt-bearer"
REQUEST_TIMEOUT = httpx2.Timeout(10, connect=2)

request = {
    "grant_type": "refresh_token",
    "refresh_token": tokens.refresh_token,
    "client_id": CLIENT_ID,
    "client_assertion_type": JWT_BEARER,
    "client_assertion": client_assertion(),
}
issued_at = int(time.time())
response = httpx2.post(TOKEN_URL, json=request, timeout=REQUEST_TIMEOUT)
body = response.json()
tokens = ConnectionTokens(
    refresh_token=body["refresh_token"],
    access_token=body["access_token"],
    expires_at=issued_at + body["expires_in"],
    refresh_expires_at=issued_at + body["refresh_token_expires_in"],
)
```

**The library.** `httpx2` arrives with the Anthropic SDK.

**The body.** Two fields state what is wanted: the grant type and the customer's current refresh token. The other three identify your app, so client authentication travels in the JSON. `CLIENT_ID` starts with `clid_`, and `client_assertion()` returns the JWT stored in the file that `CLIENT_ASSERTION_FILE` names.

**The timeout.** Connecting may take 2 seconds and the answer 10 seconds. A third setting, `SECOND_REQUEST_DEADLINE_SECONDS = 4`, limits when a lost request may be repeated. It has to stay below 10, because that gap stops a timed-out request from going out again.

**The result.** A `200` carries a new access token and a new refresh token, and both must be stored. `issued_at` is captured before the call, and each lifetime is added to it to produce an expiry in Unix seconds. In the `ConnectionTokens` dataclass, both token fields are declared as `field(repr=False)`, which keeps them out of the output when the object is printed.